**PDF page limit per Claude API request**

The PDF page limit, as stated in the Claude Cookbook recipe on charts, graphs and slide decks (published March 3, 2024), is 100 pages for one request to Claude. The count is a total across all of the documents provided in that request, so it does not apply separately to each file. The recipe also said that the limit was intended to increase over time.